New instructions, a cheaper model, a different set of tools: a developer running an agent on the Claude API may want any of these partway through a session, and making the change directly invalidates the prompt cache in all three cases. The cache-preserving routes are as follows. New instructions go into an appended `role: "system"` message, where the model supports one. Cheaper work goes to a subagent running the cheaper model. Changing tool needs are met by tool search, which discovers tools dynamically and adds their schemas without replacing what is already there.